**Programmatic tool calling: where the time goes**

Programmatic tool calling on the Claude API lets the model write a script that makes tool calls from a code execution container, and it shifts time between phases of a job. In the November 2026 latency cookbook's insurance payout demo, run on Claude Opus 5.5 at medium effort, fetching pages took 26.8 seconds from the script versus 17.3 seconds with direct calls, 9.5 seconds slower, because those requests include writing the script. Answering took 9.2 seconds versus 29.6, which is 20.4 seconds faster, because the script added up the payouts in code and the model only reported the printed total.